A legal-aid intake form helper calls Claude on Amazon Bedrock, and its developer has changed the region in her AWS profile. The application keeps using the previous one. She restarts it twice with no effect.

The Bedrock clients in the `anthropic` Python SDK 1.x, `AnthropicBedrock` and `AsyncAnthropicBedrock`, try three sources in sequence:

1. the `aws_region=` argument
2. the `AWS_REGION` / `AWS_DEFAULT_REGION` environment variables
3. the region configured for the boto3 session / `aws_profile`

The profile comes last, so it counts only when the first two sources supply nothing. Debugging follows the same order. Her constructor call has no `aws_region=`, but her env file still sets `AWS_DEFAULT_REGION`, which takes precedence over the profile. She can update that variable or remove it so the lookup reaches the profile. If all three sources are empty, construction raises `ValueError`.